**File guide: the `src/` directory of the Linear × Claude Managed Agents quickstart**

The quickstart in `managed-agents/linear` of anthropics/claude-quickstarts bridges Linear issues and a Claude Managed Agent, an agent that Anthropic runs with server-side sessions. Five source files divide the work.

| File | Job |
|---|---|
| `src/main.ts` | Bun server and its routes |
| `src/oauth.ts` | Linear OAuth and the token store |
| `src/resources.ts` | Finds the agent and environment IDs |
| `src/agent.ts` | Starts sessions |
| `src/managed-agents-webhook.ts` | Posts replies |

In `src/oauth.ts`, the Linear OAuth flow uses `actor=app` and a `state` value that is single-use.

For IDs, `src/resources.ts` looks in `claude-lock.json`, the lockfile that the `ant apply` command writes. Where the lockfile has no entry, it falls back to `CLAUDE_*_ID`.

`src/agent.ts` covers the inbound side, namely `sessions.create` and the `user.message` with routing metadata. An @mention in Linear hits `/linear-webhook`, the session is created with that metadata, and the route answers 200. From there Claude runs on Anthropic infrastructure until the session is idle.

The outbound side belongs to `src/managed-agents-webhook.ts`, whose sequence is `beta.webhooks.unwrap`, then a filter by metadata, then the reply. Its trigger is the `session.status_idled` event delivered to `/managed-agents/webhook`. On receiving it, the bridge fetches the session with `sessions.retrieve`, reads the metadata and sends the answer to Linear through `createAgentActivity`.